Someone who asks "can we ship this" or "what are the legal issues with [product]" is making the kind of request that one skill in Anthropic's claude-for-legal repository is written to handle, as are "review this launch" and "legal review for [feature]". The user points it at the launch with a product requirements document (PRD) file, a Drive link or the ID of a tracker ticket, matching its argument hint:

```
argument-hint: "[PRD file | Drive link | tracker ticket ID]"
```

That skill is launch-review in the product-legal plugin, invoked as `/product-legal:launch-review`.